Configuring a workload authorization grant (WAG), a by-request Claude Managed Agents beta on the Claude API, runs in five steps:

1. Create a vault, a container for credentials. In Python:

```python
vault = client.beta.vaults.create(display_name="Service accounts")
print(vault.id)
```

2. Add a credential of type `wag` to that vault.
3. Copy the `issuer` URL from the response.
4. Register the issuer with the MCP server's authorization server.
5. Reference the vault at session creation, as with any other vault.

The agent can then call the server under its own identity.